**Questions about reading a theory-of-change diagram from Claude**

*What am I looking at?*
When asked for a program's theory of change and its weak links, Claude draws a chain of boxes inline in the chat, from inputs through outcomes to impact. Each arrow between boxes can be clicked to reveal the assumption it depends on.

*What do the arrow colors mean?*
Claude Academy's youth mentoring example uses color-coded arrows. Amber there indicates a link that rests on assumption more than on data, and a legend distinguishes weak assumption from stronger evidence. That diagram also carries a note to click any arrow, plus follow-up buttons that ask what would break a link and what should be measured.

*Should I treat Claude's ratings as final?*
No. What Claude surfaces is a reading of your program, not a verdict on it, and you should compare it with your own understanding.

*What if Claude marks an arrow strong and I have been privately worried about it?*
Tell Claude what you have observed. In a mentoring program, for instance, you might report that mentors and students meet regularly but trust is slow to form. With that information, the note under the arrow can be rewritten around your evidence.

*Can the diagram become prose?*
Yes. Ask Claude to write the narrative version, and it converts the boxes and arrows into paragraphs. The result is a starting draft for the logic model section of a proposal, the part that lays out how the program's inputs lead to its outcomes.